An accounting software team already runs its invoice-matching assistant on Managed Agents. Now they want Claude to click through an old desktop ledger program that has no programmatic interface, and an engineer has spent an afternoon looking for where to attach his TypeScript desktop-control class to the existing agent.

He won't find a place for it. The browser and computer use SDK toolsets, the beta Python and TypeScript classes that link Claude to a browser or desktop the developer supplies, are not available in Managed Agents. They are used with the Messages API.

The ledger work therefore needs its own Messages API loop. The engineer builds a computer toolset instance around his driver, the code that operates the desktop. He passes that instance in `tools` to `client.beta.messages.toolRunner` with a supported model such as `claude-opus-5-6` on the Claude API, and the tool runner handles the loop.